The print shop's job agent now shows `{"type": "always_ask"}` everywhere the developer looks, so each tool call should wait for a person. Some print runs are still being queued without anyone's say-so.

An agent update in Claude Managed Agents on Amazon Bedrock (beta) has a limited reach. It misses these sessions:

- Sessions that already exist.
- New sessions that name an older version of the agent.
- New sessions that override the agent's tools, because the override replaces them.
- New sessions of a coordinator, an agent that lists other agents, until it is updated to name the new version.

The developer should update any such coordinator, sending its whole agent list and keeping the other entries' versions. Next comes a check of how sessions are started, with `always_ask` added to any override. Finally, existing sessions of the agent or its coordinators get archived and replaced with new ones.